Your Anthropic account team is the contact when you want agents, sessions, and session history held on infrastructure you own. A self-hosted sandbox doesn't deliver that, since it moves only the sandboxes. The arrangement that does is self-hosted Claude Managed Agents, where you operate all of the Managed Agents (beta) service. Even in this setup, the default is that conversation history and tool results go to Anthropic with every model request.